**Q: No calendar connector. Can I still use the claude-for-legal board-minutes skill?**

You can. When the calendar connector is not authorized, or when it returns nothing, the board-minutes skill in Anthropic's corporate-legal plugin has Claude ask you directly: what meeting, what date, and what type, meaning the full board or a particular committee. With an authorized calendar that does return matches, Claude instead lists the board or committee meetings it found, each with name, date, time and location or virtual status, and asks: "Which one are these minutes for? Or is it a different meeting not on here?"